The Query Routing Playbook of the `zoom-general` skill, in the partner-built Zoom plugin for Claude, has one stated goal: convert a complex developer query into `selected_skills`, `execution_order`, `assumptions` and `next_actions`. Those four outputs are the fields of its JSON handoff contract, which the playbook illustrates this way:

```json
{
  "selected_skills": [
    "zoom-general",
    "zoom-oauth",
    "zoom-meeting-sdk",
    "zoom-webhooks"
  ],
  "execution_order": [
    "zoom-general",
    "zoom-oauth",
    "zoom-meeting-sdk",
    "zoom-webhooks"
  ],
  "assumptions": [
    "embedded meeting experience required",
    "server-side event endpoint available"
  ],
  "next_actions": [
    "confirm OAuth scopes",
    "implement auth/token flow",
    "implement runtime integration",
    "implement event consumer and verification"
  ]
}
```